**Check before you build the continue request**

Resume logic that always reads a token from the last thread response and places it in the next request has a gap: the token may be absent. The Claude API does not promise a token for each response on a message thread, even when the request enabled resuming. Test for the token first, and route the missing case to your no-token handling. The token in question belongs to Resumable Messages, which is in beta under `resumption-2026-10-08`.